Two teams at a translation agency share a workspace on Claude Platform. The subtitling team has packaged its timing rules for Claude, and the dubbing team's developer asks for a copy so he can upload his own duplicate.

No duplicate is needed. The package is an Agent Skill, a directory with `SKILL.md` and bundled files, and the Skills API provides workspace-scoped distribution. After one upload through the API, the Skill is available to all members of that workspace, the dubbing team included.

An exception applies to Claude Models on Google Cloud (Anthropic managed), where Skill sharing works differently, so an agency running there should not assume this rule. Shared access also has a consequence for production: a request that omits `version` gets the latest version, which any workspace member's upload changes immediately. Both teams should pin a specific version for live traffic.